`managedMcpServers`, the Claude Code key (v2.1.259 or later) that provides remote MCP servers to every user, has effect only in managed settings. In user, project or local settings, Claude Code ignores it and gives a warning. Two places in the Claude Desktop app don't read the key at all: the Code tab on a third-party deployment, and Cowork sessions.